**If a managed sandbox vendor hosts the container that Claude Code runs in, can I skip the security review? Isolation is their job at that point, right?**

Not entirely. Several managed sandbox and remote execution services can host a Claude Code container on your behalf, but the checklist is identical to the one for a container you operate yourself. Review:

1. What is mounted writable.
2. Which credentials and tokens can be reached from inside the container.
3. What the network egress policy allows.

The general limits of isolation apply as well. A Claude Code session with network access can leak data Claude can read, and a session with write access to your project directory can alter the code there.